"Which file sets the closing time on the ticket kiosks?" asks a developer at a science museum. Her coding agent, running Claude Opus 4.6, launches two helpers to explore the repository and eventually returns one filename. A single text search would have found it.

This matches a known tendency. Claude Opus 4.6 leans strongly toward subagents, the specialized helpers that a main agent delegates to, and it might spawn them when a simpler, direct approach would suffice. Code exploration is the typical case: one grep call is often faster and sufficient.

The remedy is explicit guidance in the prompt about when subagents are warranted and when they aren't. Anthropic's sample wording reserves them for tasks that can run in parallel, require isolated context, or involve independent workstreams without shared state. It tells Claude to work directly on simple tasks, sequential operations, single-file edits, and work that carries context across steps.